To send a message as a bot in Zoom chat, an integration issues this request:

```
POST /v2/im/chat/messages
```

The partner-built Zoom plugin for Claude records the endpoint in its team-chat skill's `api-reference.md` file, inside Anthropic's knowledge-work-plugins repository. There it appears under the heading "Chatbot API (bot-level)", which identifies the interface in question as the Zoom Chatbot API. For the authoritative schema, the plugin points to Zoom's official REST reference.